The earnings-analysis skill in Anthropic's anthropics/financial-services repository treats beat/miss analysis as a critical requirement of an earnings update. It tells Claude to lead with whether the company beat or missed estimates. Claude is then to quantify the variances, and the skill offers "Revenue beat by $120M or 3%" as illustrative wording. The skill also asks for an explanation of why results differed from expectations.